**Q: Who's responsible for tidying up after a dynamic workflow in Claude Managed Agents, me or the server?**

The server is. In Claude Managed Agents (beta), every thread created for a workflow run is archived by the end of that run at the latest. Archiving can also happen earlier, as soon as the thread returns its result or the run has no more use for it. An archived thread shows status `terminated`.

Your client can skip this step entirely, and while the run is open it isn't allowed to do it. An archive request for one of the run's threads comes back as a 400 with `error.details.error_code` set to `"workflow_run_open"`. The exception is a thread that the server has already archived, which doesn't produce that error.